KoalaFix's `docs_search` and `docs_read` tools search and read help pages. They exist to answer "how do I..." questions, and the answers come from KoalaFix's own docs. The pair belongs to the ten tools of the KoalaFix connector, a shared memory for software teams that use more than one AI tool, listed in the Claude marketplace.